Before a nonconformance report in the claude-for-manufacturing plugin can move down its chain, it needs to point at the requirement that was violated. The pointer carries `source`, `document`, `locator`, `characteristic` and `stated_value`, for instance a customer drawing, the file "4471-B-drawing.pdf", the locator "p2, datum B, 4x mounting holes", true position and "0.002 in max". Leaving it null is allowed only if the flag `requirement_not_locatable` is set to true. The plugin's NCR contract calls this gating object `requirement_cited` and marks it required to proceed.